# Design note: why Claude in Excel reads, reports, then waits

When Claude in Excel reviews a workbook, its work follows an order: read everything, explain the structure, report all problems, and change data only with permission. Each stage serves someone who is responsible for a model they didn't build, such as an accountant handed an ASC 606 revenue recognition workbook in an audit or through a transaction.

**Full reading comes first.** Asked about a model, Claude in Excel reads each sheet before it answers. In the Claude Academy tutorial on ASC 606 validation, that meant six sheets. The complete pass avoids the mistakes that come from incomplete context, and it sets a baseline for later questions.

**The explanation covers connections.** With the whole file read, Claude describes how the schedules tie together, the paths data takes, and which parts feed which others.

**Problems are reported as a set.** Reconciliation gaps, duplicate entries and missing data can sit on different sheets. A person clicking through tabs discovers them one at a time. Claude in Excel raises them proactively and puts everything it found in front of the user at the start. The choice of what to address first stays with the user.

**Fixes need a yes.** For a given problem, Claude shows what is wrong, displays the math, explains the fix it recommends and states what will change. It then stops. Nothing is modified until the user confirms, for instance with "Yes, go ahead." That pause lets the user verify the logic and stay in control of what changes in the workbook.